An application that stops a TypeScript Agent SDK query midway may want to know which messages were still pending when the stop landed. That list arrives as an `SDKControlInterruptResponse`, provided the Claude Code CLI lists `interrupt_receipt_v1` among its `SDKSystemMessage.capabilities`. On a CLI older than v2.1.205 there is no such receipt and the value is `undefined`, so code should check before reading it. The call that does this is `Query.interrupt()`, which requires streaming input mode.

```typescript
// q is the Query object returned by query(), in streaming input mode
const receipt = await q.interrupt();
if (receipt !== undefined) {
  console.log(receipt);
}
```